Two citations in the same `claude-opus-5-6` reply may show matching block ranges and still point to different pages. Take a Claude Messages API conversation in which an overview page ("https://docs.company.com/overview") is sent as a `search_result` in the first user message and a pricing page ("https://docs.company.com/pricing") comes back later in a `tool_result`. Each page consists of one text block, so both citations read `start_block_index: 0` and `end_block_index: 1`. They differ in position within the request: the overview citation has `search_result_index: 0`, and the pricing citation has `search_result_index: 1`.